Fetching the previous page of Workspace members from the Claude API's beta List Workspace Members endpoint requires a cursor for the `before_id` query parameter. The current response already provides one: the ID that opens its `data` array of members. That ID is reported in the top-level field `first_id`. Because the field may be null instead of a string, client code should allow for both types.